**I only want the unanswered limit requests, 50 at a time. What filters exist?**

The Claude Enterprise Admin API (public beta, Enterprise plans with usage credits enabled) offers four query parameters on `GET /v1/organizations/spend_limit_increase_requests`. `status[]` takes `pending`, `approved`, or `denied`; repeat it for several values, or omit it to get all. `actor_ids[]` narrows by requester using `user_...` IDs. `limit` sets rows per page from 1 to 1000, with a default of 20. `page` takes the `next_page` value from the previous response. Your case looks like this:

```bash
curl "https://api.anthropic.com/v1/organizations/spend_limit_increase_requests?status[]=pending&limit=50" \
  -H "x-api-key: $ANTHROPIC_ADMIN_KEY"
```